Grace owns a hair salon and misses calls while her hands are busy. She has read that a Claude marketplace plugin called Inkbox gives an AI assistant its own phone number, and she hopes the assistant could pick up and speak with clients.

The Inkbox connector does not do that. Its listing notes that voice is not part of the connector: it cannot place, answer or end calls, and it generates no audio or synthetic speech. Calls are read-only here. What the assistant can do is review the history and text transcripts of calls that already took place. For live exchanges with clients, the channels Inkbox offers are written ones: email, SMS, iMessage and, when it is enabled for Grace's Inkbox identity, WhatsApp.